A property manager sits beside a colleague who uses the same desktop AI tool she does, yet he finishes his tenant reports far sooner. She wonders whether he has found a hidden setting she missed.

Anthropic's Claude Cowork Product Guide says there is no such setting. In its words, the people who get the most out of Claude Cowork "aren't using a secret feature." They rely on three habits. They front-load context, meaning they supply the relevant background at the start. They are specific about what they want. And they know when to stop and hand the work off.

For the property manager, that means naming the folders and messages Claude Cowork should read, stating the format and length of each report, and recognizing when a job suits another tool. The guide sends production code across a repo to Claude Code and quick factual questions to Claude.ai.